# Design note: consuming MCP Registry data in an aggregator

This note covers an aggregator, meaning a service that builds its own index of Model Context Protocol servers from the official MCP Registry at `registry.modelcontextprotocol.io`. Three properties of the registry shape the design.

## Listed does not mean reviewed

The MCP Registry offers no moderation guarantees, and consumers are told to assume minimal-to-no moderation. Entries that qualify for removal may remain in place because nobody has removed them yet. As a community-supported project with limited capacity for active moderation, the registry leans largely on upstream package registries (NPM, PyPI, and Docker are examples) and on downstream subregistries (such as the GitHub MCP Registry) for deeper review. Our index therefore treats scraped entries as unreviewed data.

## Removed does not mean absent

Removal sets a server's `status` to `"deleted"`, while the metadata can still be read through the MCP Registry API. A sync job that looks only for vanished entries would miss removals, so ours reads `status`. Aggregators may drop deleted servers from their indexes, and we choose to do so. The job must also tolerate metadata that has been overwritten or erased, which the registry may do in extreme cases such as unlawful metadata.

## The data is not yet stable

The registry is in preview. Breaking changes or data resets may happen before general availability, so we design our index to be rebuilt from scratch. Problems we find in the registry get reported at https://github.com/modelcontextprotocol/registry/issues.